`/corporate-legal:matter-workspace close <slug>` archives a matter in the claude-for-legal corporate-legal plugin and never deletes it. The matter's folder moves from `matters/<slug>/` to `matters/_archived/<slug>/`, where `<slug>` is the matter's short name, and the close date is logged in the matter's `history.md`. A closed matter is no longer active but remains readable for retention and conflicts purposes.